`/claude-api build-eval` is a Claude API skill from Anthropic that can help create evals, the sets of test tasks used to measure an agent. It serves two cases. One is a first end-to-end eval set owned by the central team responsible for the agent's overall quality. The other is the small evals that each contributing team ships along with its own skill. Anthropic's October 22, 2026 article on folding subagents lists it among the skills chained in its migration kit.